**What should my prompt say about compaction?**

*Building a Claude Code-style harness that compacts context and lets the agent save notes to files. Does Claude need to be told?*

Telling it is worth considering, because without that information Claude might try to bring its work to a close as the context limit nears. Cover three points: compaction is automatic, token budget concerns are no reason to stop, and progress should be saved first. For example:

```text
Your context window will be automatically compacted as it approaches its limit, allowing
you to continue working indefinitely from where you left off. Therefore, do not stop
tasks early due to token budget concerns. As you approach your token budget limit, save
your current progress and state to memory before the context window refreshes.
```

This applies to harnesses that really do compact context or save it externally.